**Tool results appear on both sides of a turn span**

Tool results can be found in either content attribute of a Claude Managed Agents turn span traced with OpenTelemetry in Full content mode (not the default, Metadata only). Results that you send count as input, along with your messages, `system.message` events and messages from other threads, and all of these are in `gen_ai.input.messages`. The agent's side, made up of its messages, tool uses and tool results, is in `gen_ai.output.messages`. For an organization under a HIPAA or FERPA data-handling restriction with Anthropic, destinations export metadata alone.